Amara, a technical writer, ran the restore command that Claude Code suggested after reporting a corrupted configuration, yet the same error came back. Her colleague hit the error with no restore command printed at all.

Both follow the same recovery path for `~/.claude.json`, the Claude Code file holding account details, MCP servers and per-project state. When the output has no `cp` line, or the error returns after running it, open the file. If it still has the configuration, fix its JSON. If that can't be done, copy another `.claude.json.backup.<timestamp>` file from `~/.claude/backups/` over it, provided one exists, or rename the file. Renaming has a cost: with no file at `~/.claude.json`, Claude Code starts with default settings and none of what the file held.